The `content-creation` skill in Anthropic's marketing plugin (repository anthropics/knowledge-work-plugins) declares in its frontmatter, the metadata block at the top of its SKILL.md file, when it should be used. The description names writing any marketing content, along with needs for channel-specific formatting, SEO-optimized copy, headline options or calls to action. The frontmatter also sets `user-invocable` to `false`:

```yaml
name: content-creation
description: Draft marketing content across channels — blog posts, social media, email newsletters, landing pages, press releases, and case studies. Use when writing any marketing content, when you need channel-specific formatting, SEO-optimized copy, headline options, or calls to action.
user-invocable: false
```